How does an application pause a conversation with Claude for minutes without keeping a Messages API request open? It simply delays its reply. After a slow tool such as a build has been marked `status: "running"` and Claude has nothing left to do, Claude's response contains a tool call that the application leaves unanswered until the build completes. Only then does the next request go out. The unanswered call is the `wait` call of the Claude Messages API's async tools feature.